An explicit `fallbacks` list names models on which a declined request can be re-run, and on Claude Fable 5.2 it may contain only that model's permitted fallback targets. A list carried over from Claude Opus 5.5 needs review for that reason. The parameter is in beta on the Claude API and Claude Models on Google Cloud (Anthropic managed), with the `server-side-fallback-2026-07-01` beta header. Refusal code must also handle every `stop_details.category`, including ones never seen from Claude Opus 5.5.